Devon, a freelance developer, sees `HTTP error (status 503)` on a client's trace export and looks for the text the server sent back, hoping it explains the failure. He won't find it in that message.

The `last_error` attribute of an Anthropic telemetry destination describes the most recent failed delivery. It appears under `delivery_health.traces` in the `anthropic_beta_telemetry_destinations` data source of the public beta Anthropic Terraform provider. The message never contains the endpoint's response body, a header value, a network address or TLS details. For the same reason, a `TLS failure` message comes without any specifics about the TLS problem.

To interpret the short message, Devon can read the OpenTelemetry export guide, which explains the likely cause of each error. The time in `last_error_at` tells him when the failure happened.